Claude Slides is the presentation option that Anthropic described in its Claude changelog on September 16, 2026. It lets a user start a presentation from a slide template instead of a blank page. A deck can be requested in any Claude conversation or from the Artifacts tab, then edited with Claude or directly. The Slides template was announced as a beta on paid plans.